The default block of the Anthropic Terraform provider is the `provider "anthropic"` block without an alias. Any resource lacking a `provider` line uses it, and at a terminal it authenticates with the active `ant` profile. In a Claude API configuration that mixes organization resources with Managed Agents resources, that active profile should be a workspace login. The first command activates it, and the second is the replacement when no profile named `default` exists:

```bash
ant profile activate default
ant auth login --profile default
```